Matching fetched content to the call that requested it comes down to one identifier in a Claude Messages API stream. Claude's web fetch call is a `server_tool_use` block with an `id`, for example `srvtoolu_xyz789`, and the result repeats that value in `tool_use_id`. Inside the result, a `web_fetch_result` gives the `url` and a `document`, whose `source` can be `"type": "text"` with `"media_type": "text/plain"` and the page text in `data`. A `content_block_start` event carries the whole block, whose type is `web_fetch_tool_result`:

```json
{
  "type": "web_fetch_tool_result",
  "tool_use_id": "srvtoolu_xyz789",
  "content": {
    "type": "web_fetch_result",
    "url": "https://example.com/article",
    "content": {
      "type": "document",
      "source": {
        "type": "text",
        "media_type": "text/plain",
        "data": "Article content..."
      }
    }
  }
}
```